# Annotated trace: five shell calls from one subagent

This illustrative trace follows one subagent in Anthropic's orchestration mode example for the Claude API (Python SDK, `claude-opus-5-6`). A subagent is a small agent loop that handles one subtask with the `bash_20250124` tool. The script was started in a project folder that has a `src` subfolder. The function `handle_bash_block` receives each call's input and returns `(output, is_error)`, passing valid commands to `run_bash`. Nothing is sandboxed, so every command has the launching process's permissions.

**Call 1:** `{"command": "cd src"}`
Result: `("(no output)", False)`. The command succeeded silently, and empty output is replaced by that placeholder.

**Call 2:** `{"command": "pwd"}`
Result: the project folder, not `src`. Commands start in the launch directory, and the example opens a fresh subshell per call for clarity, so the earlier `cd` is gone. With `DOC_TEST_MODE` set, the path would be a throwaway fixture directory that is removed on exit.

**Call 3:** `{"command": "exit 2"}`
Result: `("(exit code 2)\n(no output)", True)`. A nonzero status adds the prefix and marks an error.

**Call 4:** `{"command": "sleep 90"}`
Result: `("command timed out after 60s", True)`.

**Call 5:** `{"restart": True}`
Result: `("Shell restarted.", False)`. The handler only returns that text:

```python
if block.input.get("restart") is True:
    return "Shell restarted.", False
```

Had the input held an empty, missing or non-string `command`, the handler would have returned `bash error: no command was provided.` as an error. Output over the limit would end with `(truncated at 8000 chars)`.

Calls 2 and 5 show where the example departs from the `bash_20250124` contract, which describes a persistent session. A production agent should put a long-lived shell behind the tool, so that the working directory, the environment and `restart` act as documented.